**From local servers to remote ones: MCP and Claude's Integrations**

The Model Context Protocol, usually shortened to MCP, is an open standard that connects AI apps to tools and data. Anthropic launched it in the November before its May 1, 2025 announcement of Integrations. For the months in between, support for MCP was limited to Claude Desktop and worked only through local servers.

Integrations removed that limit. With the feature, Claude can work with remote MCP servers across both the web and desktop apps. The arrangement has two sides. Developers build and host servers that enhance Claude's capabilities. Users discover those servers and connect them to Claude, and they may connect any number of them.

Anthropic described what a connection gives Claude in terms of context and action. Once a person's tools are connected, Claude gains deep context about that person's work, and Anthropic named three kinds: project histories, task statuses and organizational knowledge. Claude can also take actions across every surface, according to the company.

On the developer side, Anthropic said that a custom Integration could be created in as little as 30 minutes. It pointed to two routes. One is Anthropic's own documentation. The other is a solution such as Cloudflare, which provides three things built in: OAuth authentication, transport handling and integrated deployment. The 30-minute figure is Anthropic's stated best case ("as little as"), not a typical build time that it measured and reported.